**Two pauses before a linked remote session begins**

Someone who follows a link into Claude Desktop gets two chances to catch a wrong or unwanted value. The first comes when Desktop asks for confirmation, which is the time to look at the host and folder. The second comes ahead of sending, when the prefilled prompt and the selected environment deserve a read. Both checks matter because the author could be anyone. They apply to `claude://code/new` SSH links, supported in Claude Desktop v2.110.0 or later.